"Outputs" is the final section of the practice profile template in Anthropic's privacy-legal plugin (claude-for-legal repository). It records the folder where completed privacy impact assessments (PIAs), data processing agreement (DPA) reviews and triage results are saved, and the file naming convention, which may be "ad hoc". It also holds the path or URL of the published privacy policy, the date that policy was last updated, and the date of the last policy-monitor sweep, which is updated automatically.